`CLAUDE_ENABLE_BYTE_WATCHDOG_BEDROCK` applies to Claude Code sessions that use Amazon Bedrock. Setting it to `1` enables the byte-level streaming idle watchdog, which closes stalled connections, on Bedrock's `vnd.amazon.eventstream` responses. The same setting also enables the first-byte deadline on Bedrock streaming requests. The variable is off by default, and the watchdog's timeout is configured with a separate variable, `CLAUDE_STREAM_IDLE_TIMEOUT_MS`, in milliseconds.

```bash
export CLAUDE_ENABLE_BYTE_WATCHDOG_BEDROCK=1
export CLAUDE_STREAM_IDLE_TIMEOUT_MS="600000"
claude
```